The preserved thinking check is something to look up before a Claude API cost change alters conversation history, the `system` prompt or the `tools` definitions, or swaps one Claude model for another. Each of those levers interacts with the check. Which models run it, and what happens on each model when it fails, is documented on Anthropic's Preserved thinking page. That page also governs which history edits are valid; the client-side prune recipes in Anthropic's cost guide and cookbook do not account for it.